**Q: What is the "catalog refresh" in Anthropic's Small Business plugin?**

A: It is a bulk product pass for online stores, defined in `reference/catalog_refresh.md` of the `seo-ai-visibility` skill. That skill ships with Anthropic's Small Business plugin in the anthropics/knowledge-work-plugins repository on GitHub. The pass has three steps: Claude scores every product in the catalog, rewrites the worst listings, and applies the changes in batches that the store owner approves. The reference file summarizes it as "Score every product, rewrite the worst, apply in approved batches." The work covers how products are described, meaning their titles, descriptions, image alt text and SEO fields.